**A user sends a second message before Claude has replied**

A chat app on the Claude Messages API appends a one-turn system reminder after a user's message. If a second user message is then added straight after the reminder, with no assistant turn between, the request fails with a 400 error. The same happens when an agent sends a round's tool results as separate user messages with a reminder among them; the fix is one user message holding all results, followed by the reminders.

Turn-scoped system messages (`clear_at: "next_user_message"`, beta header `mid-conversation-system-clear-at-2026-08-21`) follow the normal placement rules for content-carrying system messages, even once cleared.